**Is tool search reserved for Opus models?**

*I remember it as a top-tier feature. We run `claude-haiku-4-5-20251001` for most traffic and are weighing different ways of calling Claude.*

No tier restriction applies. The tool search tool, which lets Claude load tool definitions on demand from a large catalog, is available on every model through the Messages API, including `claude-haiku-4-5-20251001`. What matters is the API you call:

| API | Tool search tool |
| --- | --- |
| Messages API | Available |
| Message Batches API | Can be included in requests |
| Managed Agents | Not available |

Your current model works for direct Messages API calls, and batch requests can carry the tool as well. Managed Agents is the exception, so a design that depends on the tool search tool shouldn't be built there.